The team behind an editor plugin for pair programming hears that Claude Fable 5.2 goes quiet for long periods during multi-turn tasks. They would like to prompt it for updates mid-run, but worry about a larger bill and slower sessions.

Anthropic measured this on multi-turn coding tasks. After several silent tool-calling steps, the agent loop appended "The user hasn't heard from you in a while: say in a few words what you're doing, then continue." That reminder roughly halved Claude Fable 5.2's longest silent stretch, without a noticeable increase in tokens or time.

To use it, the team appends the reminder after the latest tool results as a turn-scoped system message, meaning one marked `clear_at: "next_user_message"` (beta, `mid-conversation-system-clear-at-2026-08-21` header). Their platform must support mid-conversation system messages.